**Q: A colleague told me the mabl plugin has tools that mention Playwright and Xray. Is that true?**

Your colleague is right. The mabl MCP server, listed as the mabl plugin in the Claude marketplace on claude.com, includes one tool with Playwright in its name and two with Xray in theirs. It also lists a tool named for getting the current user:

```
assign_xray_to_mabl_plan
assign_xray_to_mabl_test
export_mabl_test_playwright
get_current_user
```

The two Xray tools differ in the target they name: `assign_xray_to_mabl_plan` names a mabl plan, and `assign_xray_to_mabl_test` names a mabl test. The Playwright one is an export tool, `export_mabl_test_playwright`. These four appear in the same tool list as the mabl server's analysis, comparison, creation and editing tools.